**Partway through a support thread, can I rewrite the system prompt as part of my Claude Opus 5.6 migration? I'm in Ruby, if that matters.**

Apply that edit in new conversations. When a migration step for Claude Opus 5.6 changes the system prompt or the tool definitions of a Messages API request, start using the changed version when a conversation begins. In Ruby the system prompt field is `system_`. It is `system` in general and `System` in C# and Go. Tool definitions go in `tools`, spelled `Tools` in C# and Go.

If the change has to land in a thread that is already running, you might need to drop the blocks that fail. This holds for whichever model you are migrating from.